Anthropic's PHP SDK is the client library that gives PHP code access to the Claude API. Its style rests on three patterns: named parameters for optional arguments, value objects such as `Base64ImageSource` that are created through a static `with` constructor, and builders that set a value through a method like `withData()`. The runtime requirement is PHP 8.1.0 or higher, and the library can be used from any application that meets it.